`safety_event`, in Claude Code sessions on v2.1.307 through v2.1.311 that still send this OpenTelemetry event, covers two signals beyond refused tool calls. An event with `category` equal to `"hook_review"` shows which result or turn end a hook blocked, with `hook_event`, plus `tool_use_id` for a tool call. An event whose `sandbox_violation_count` is present and isn't `"0"` shows that the sandbox's network proxy refused a connection or request from a Bash or PowerShell command.